**Paging through Claude Academy enrollments**

Enrollment results arrive one page at a time, so reading further means sending back a token from the previous response:

```bash
curl "https://api.anthropic.com/v1/organizations/academy/enrollments?page=$NEXT_PAGE" \
    -H 'anthropic-version: 2026-10-21' \
    -H "Authorization: Bearer $ANTHROPIC_API_KEY"
```

Here `$NEXT_PAGE` holds the `next_page` value, a string or null field that sits beside the `data` array of enrollments in a successful (200) JSON response. This Claude API endpoint, List Academy Enrollments, needs an Admin API key with `read:academy` and a Claude Enterprise organization without HIPAA readiness enabled. Claude Platform (Claude Console) organizations cannot call it.